A freelance developer has installed the partner-built Zoom plugin for Claude, from the GitHub repository anthropics/knowledge-work-plugins, and wants to know whether it has guidance on putting a whole Zoom meeting page inside a client's website. It does, in a skill called `zoom-meeting-sdk-web-client-view`, which covers the Client View of the Zoom Meeting SDK for Web. Client View is the full-page meeting experience built on the `ZoomMtg` object.

She will not call this skill by name herself, because its front matter marks it as not user-invocable. It lists the phrases that trigger it instead:

```yaml
name: zoom-meeting-sdk-web-client-view
user-invocable: false
triggers:
  - "meeting sdk client view"
  - "zoommtg"
  - "full page zoom ui"
  - "password"
  - "preparewebsdk"
```

The five triggers are "meeting sdk client view", "zoommtg", "full page zoom ui", "password" and "preparewebsdk".